**Begging the model to keep it light**

A parcel locker company routes customer messages into a handful of categories with Claude. The job is simple and the volume is large, so the developer has filled the prompt with pleas like "do not overdo it" in an attempt to hold token use down.

A dedicated control exists on Claude Platform: the effort setting. Effort determines how many tokens Claude spends on a response. It is a trade between thoroughness and token efficiency, so turning toward efficiency means giving up some thoroughness, and the reverse.

For message routing, the developer can lean toward token efficiency because the task needs little depth. If the same company later has Claude investigate a tangled lost-parcel dispute, it can lean the other way and accept more tokens in exchange for a more thorough response.